**Q: We reach Claude through Microsoft Foundry. Is Code Mode in Claude Code only for people with a Claude subscription?**

No. Code Mode, the experimental Claude Code feature in which Claude writes JavaScript that makes its tool calls, works with a Claude subscription, a Console account, or a cloud provider such as Amazon Bedrock, Google Cloud's Agent Platform, or Microsoft Foundry. With a cloud provider you need Claude Code v2.1.331 or later. It can't be used through a gateway, with Claude for Government, or in an organization that uses the HIPAA configuration. An Enterprise Admin Console sign-in narrows the cloud choices to Agent Platform or Amazon Bedrock without the Mantle endpoint, which leaves Foundry out in that case.